**I just subscribed to Claude Pro and can't find a separate box for my billing address. Did I skip a step?**

You didn't miss anything. On Claude Pro, Max and self-serve Team plans, the billing address is set for you automatically, and it matches the billing address of your payment method. Whatever address is attached to the payment method you pay with becomes the address that Anthropic uses to calculate taxes on your Claude purchases. To change it, open Settings > Billing and click "Update" to the right of your current payment method. Should you need a billing address that differs from your payment method's address, that request goes through Anthropic's Support team, with documentation of your primary business location.